**Q: Building retry logic around Claude's plugin marketplace validation. Which `manifest_error_code` values are worth retrying?**

In a Claude Plugins API validation report (Claude Enterprise only), `manifest_error_code` identifies why nothing could be validated. Send the same request again later for these seven:

- `marketplace_host_rate_limited`
- `marketplace_host_server_error`
- `marketplace_host_timeout`
- `marketplace_host_unreachable`
- `marketplace_repo_access_denied`
- `marketplace_validate_deadline_exceeded`
- `marketplace_validate_network_error`

Any other code usually points to something you need to fix, and `manifest_error` describes it. New codes may be added, so handle values you don't recognize. Be careful with `marketplace_validate_deadline_exceeded`: it can come back repeatedly when the plugin sources outside the marketplace are too many or too large.